With the komoot connector, Claude can find routes for four activities: hiking, cycling, running and mountain biking. The routes come from komoot's community-verified route library, as the connector's listing in the Claude marketplace describes it. komoot itself is a service for discovering outdoor routes and points of interest near any location.